An hour into a migration, a backend developer has forgotten a file name mentioned early on. He scrolls up and can't find it. He also hesitates to ask, because he wants the session's history to stay focused on the migration and not fill up with small reminders.

Claude Code has a command for this: `/btw`. It asks a side question about the current work without adding to the conversation history. He types the command followed by the question:

```
/btw what was the name of that config file again?
```

In the terminal, the answer appears in a dismissible overlay, and he closes it to return to the prompt. The command suits this case because the file name already came up in the session. A `/btw` question has no tools and answers only from what is already in context.